**How code calls a tool in Programmatic Tool Calling**

Programmatic Tool Calling (PTC) is the Claude API feature in which Claude writes code that calls tools inside the Code Execution environment. In the November 2025 Claude Cookbook example, `claude-sonnet-4-6` treated a tool as an async Python function. The function took one dict of inputs, the calls were awaited together with `asyncio.gather`, and each result was parsed as JSON with `json.loads`.

```python
budget_tasks = [
    get_custom_budget({'user_id': emp_id})
    for emp_id in exceeded_ids
]
budget_results = await asyncio.gather(*budget_tasks)

for i, emp_id in enumerate(exceeded_ids):
    budget_info = json.loads(budget_results[i])
```

Here `exceeded_ids` is the list of employee IDs to check.